**Q: I've scored plenty of binder designs, and my usual worry is circularity, where the checking model is basically the design model. How does the binder-gauntlet dossier handle that?**

Section 1 of the dossier template in Anthropic's binder-gauntlet skill, "Binding evidence beyond the objective", addresses this in two places. It opens with a table that sets the predictors used in design and scoring against the predictors used for checking. It also requires one sentence on independence, saying which of the checking models share training data or architecture with your design tools.

The per-design evidence has three parts: a summary of interface confidence per predictor × seed, DockQ / iRMSD to the designed pose (measures of how closely a predicted complex matches the intended one), and a consensus call.